**We run Claude Desktop on Google Cloud for one team and on a Claude API key for another. Any provider-specific requirements for fast mode?**

Each has one. Both apply to `supportsFastMode`, the `inferenceModels` field that lets users of Claude Desktop on third-party (3P) 20.10192.0 or later turn on fast mode in Code sessions.

On Google Cloud's Agent Platform, the setting works for Claude Fable 5.2, with `inferenceVertexRegion` set to `global`, `us`, or `eu`.

On the Claude API with an API key, marking the model isn't enough: the Claude Console organization that owns the key must also allow fast mode. If that organization doesn't allow it, the session continues at standard speed. The same happens when Google Cloud refuses a fast request.